A translation bureau's app has a slider for how many passes an agent may spend polishing a brochure, running from 1 to 50. The app also needs an identifier for each goal it hands over, and the developer was about to generate one locally.

Both points are covered by the `user.define_outcome` event in Claude Managed Agents (beta), which gives a session a goal and a required `rubric`. Its `max_iterations` field has a ceiling of 20, so the slider should stop there. Omitting the field gives the default of 3.

```json
{
  "type": "user.define_outcome",
  "description": "Translate the spring brochure into German",
  "rubric": { "type": "file", "file_id": "file_01..." },
  "max_iterations": 20
}
```

As for the identifier, the event is echoed back with two added fields, `outcome_id` and `processed_at`. The app can store that `outcome_id` with the brochure's job record.